**Q: I'm new to Claude plugins and our GoHighLevel contact list has gotten messy. What would Contact Manager for GoHighLevel actually let me do?**

Contact Manager for GoHighLevel, a Claude marketplace plugin made by MakeBox AI, is meant for keeping GoHighLevel contacts clean and easy to use from the chat. Its listing names five kinds of work. You can find people and segments, and you can look at one full contact card for a single person. For cleanup, it spots duplicates and empty fields. It also adds new contacts, and it changes tags or fields for many people. For a messy list, the duplicate spotting, the empty-field checks and the changes across many contacts are the parts that apply most directly.